**Q: Claude in Chrome is generally available now, so I assume Anthropic considers prompt injection solved?**

It doesn't. In its August 2026 Claude in Chrome announcement, Anthropic wrote that "Prompt injection remains a moving target." Prompt injection refers to malicious instructions hidden in websites, emails or documents that try to turn an AI agent against the user's wishes. Anthropic said its approach defends against current attacks, but that its safeguards also need to stay ahead of attackers' evolving methods. With each model release, the company said, it continues to invest in developing more sophisticated automated systems for attack discovery, red-teaming and building stronger classifiers.